One to two minutes of silence during a 1-task smoke test is normal and is not a sign of a hang, because stdout is heavily buffered until the metrics panel shows up. The results file is no better as a progress signal: `results.json` holds only `"simulations": []` until the entire run is complete. For a run in the background, the advice is to wait until the process exits, for instance with `until ! pgrep -f "tau2 run" > /dev/null; do sleep 3; done`, and only then read the results. Anthropic's τ-bench setup guide in anthropics/cwc-workshops describes this behavior for the `tau2` CLI.